# Questions about what stays out of a check for understanding

The `k12-check-for-understanding` skill in Anthropic's anthropics/k12-teacher-skills repository has Claude build a short math check as two files, one for students and one for the teacher. Much of its output guidance concerns exclusions.

**Can the student file be handed out without editing?**
Yes. `cfu_[topic-slug]_student.html` is printable and distributable as-is. Its only contents are the item prompts, the answer choices (or space to write, for constructed-response items) and a line for name and date.

**Could a student find the answer marked in it?**
The skill prohibits a correct-answer marker in that file. It also prohibits a meta block, a source label and next-step language.

**Can a figure's text description leak an item without stating the answer?**
It can. According to the skill, the giveaway is naming the property the question asks for, meaning the count, the position, the identity or the comparison. This happens whether or not the answer appears in the words.

**Does the teacher's copy label where each wrong answer came from?**
No. Neither file reports provenance. Rows for distractors, the wrong answer choices, carry no `KG` or `Training` badge, there is no Source column, and the meta block and callouts have no badge. Retrieved data continues to shape every row even though the file does not mention it.

**What appears when a progression lookup comes back empty?**
No note about the lookup appears. The skill regards an empty result as a fact about the retrieval rather than the mathematics, so the teacher guide gives the prerequisite and next-step routing that it does have and says nothing about the remainder.